Checking the result is the final stage of upgrading self-hosted Claude Managed Agents, whether it runs on Kubernetes or on Docker Compose. The check consists of starting a session on the new release and asking its agent to run a command. A command that runs means the upgrade works, and clients, which were stopped from sending messages during the maintenance window, can send them again. After that, you finish whatever changes had to wait for the upgrade, such as replacing exposed secrets.